**How long an API outage does the reference Python async tool loop survive?**

Usually less than a minute. Anthropic's reference loop for async tools on the Claude Messages API raises the SDK's retry count from the default of 2:

```python
import anthropic

client = anthropic.Anthropic(max_retries=10)
```

Those 10 retries normally take under a minute in total, and longer if the API says how long to wait. This keeps a short overload from ending the loop while a slow tool call is running.

Two situations still end it: the last retry fails as well, or the error is one that the SDK doesn't retry. The loop's `finally` block then stops the work that was running, so a test run or build in progress is cut off.